Being eligible for zero data retention (ZDR) and being eligible for HIPAA are distinct statuses on Claude Platform, and one Messages API feature shows the gap. Keeping a slow tool call open while the conversation continues qualifies for ZDR, subject to restrictions on Covered Models and excluding message threads, which aren't ZDR eligible. It doesn't qualify for HIPAA. The feature is async tools, which an application uses by declaring the wait tool and sending running tool results.